# Three credentials for one API: a comparison from openshell-policy

In the openshell-policy reference in anthropics/claude-quickstarts, the Claude Managed Agents API runs at Anthropic and manages agents, sessions and the agent loop without ever running agent code. That code runs in NVIDIA OpenShell sandboxes on a sandbox host, where `start.sh` starts the `../openshell` poller with `ON_WORK_HOOK=dispatcher/hook.sh`. Three credentials are used with the API.

| | Operator's API credential | Environment key | Session (worker) token |
|---|---|---|---|
| Holders | `ant apply`, the demo, the reviewer service, `agentpolicy stop` and `resume` | The poller, the first lines of `on-work.sh` | One sandbox's worker, over stdin; briefly the hook's `admit`, to read the session's agent |
| Powers | Create agents and sessions, run reviewer sessions, interrupt sessions, free refused sessions' work items | Claim any session queued to the worker environment | That session's routes, for a short time |
| Kept from | The sandbox host's dispatcher, any sandbox | Any sandbox | Files, arguments, environment variables, the stored sandbox definition |

The operator's credential comes from `ant auth login` or `ANTHROPIC_API_KEY`. The reviewer service holds it in `claude` mode, and so that its circuit breaker can interrupt sessions.

Only the session token enters a sandbox, and the agent can read it, because the agent's shell runs as the worker's user. As a child of the worker, that shell can also use the six routes in the policy's base rule. Four of them are pinned to the agent's own session, which stops them from reaching any other. The remaining two, the work item routes `work/*/heartbeat` and `work/*/stop`, are pinned only to the environment. On those two the limit is the API's check of the session token rather than the sandbox policy.